**`image_data`: the encoded PNG in a Python Claude request**

`image_data` in the example below is the base64 string that carries a local PNG to Claude. It is built in three steps: open the file in `"rb"` (binary read) mode, encode the bytes with `base64.standard_b64encode`, and call `.decode("utf-8")` to get a string. The Claude API Python SDK then sends it as `data` in a base64 image block.

```python
import base64
import anthropic

client = anthropic.Anthropic()

with open("image.png", "rb") as f:
    image_data = base64.standard_b64encode(f.read()).decode("utf-8")

response = client.messages.create(
    model="claude-opus-5-6",
    max_tokens=16000,
    messages=[{
        "role": "user",
        "content": [
            {"type": "image", "source": {"type": "base64", "media_type": "image/png", "data": image_data}},
            {"type": "text", "text": "What's in this image?"}
        ]
    }]
)
```